**Our context manager has always replaced the first twenty turns with a digest and kept the newest five intact. The recent turns aren't edited, so why would their thinking be a problem?**

Their thinking depends on what came earlier. On a model with preserved thinking, such as Claude Opus 5.5, each thinking block has a prefix made of `system`, `tools`, and every preceding message, and the prefix check fails if that content changes. Trimming, collapsing, or summarizing the old turns changes the prefix of the blocks in the five turns you kept, even though those turns are untouched. You have two ways out: let the Claude API write the summary, or remove the thinking from the turns you keep.